**Q: Python SDK: how do I get compliance review notices? And can I fetch just one by ID?**

A: Call `list` on the notices resource, which sits in the beta namespace of the Anthropic Python SDK:

```python
notices = client.beta.compliance.review.notices.list()
```

Here `client` is your SDK client instance. The full signature is `client.beta.compliance.review.notices.list(**params)`. It sends GET /v1/compliance/review/notices and returns `SyncPageCursor[BetaComplianceReviewNotice]`, a page object that holds `BetaComplianceReviewNotice` entries.

As for fetching a single notice, the SDK gives you no call for that. `list` is the only method on `client.beta.compliance.review.notices`, so you won't find `retrieve`, `create`, `update` or `delete` there. You read notices through the listing.